The Ontora connector for Claude lets users put questions about their organization to Claude. According to Ontora's marketplace listing, the answers are grounded in the team's knowledge and in source evidence. Users can also locate relevant people, teams and processes, explore the relationships among them, and review the quotes, transcripts and reports that support an answer. Ontora gathers this knowledge from employees through AI-led conversations.